**Should I write `null` into an OCSF attribute when the Security posture activity lacks that field? And what about fields that OCSF has no slot for?**

No nulls. In the mapping from Claude Compliance API Security posture activities to the Open Cybersecurity Schema Framework (OCSF) 1.6.0, a field that is absent or `null` means you omit the OCSF attribute. An attestation activity without a `review_date`, for instance, produces an `entity.data` object with no `review_date` key.

A field that has no OCSF attribute goes into the `unmapped` object under its Activity Feed name, meaning the name that it has on the activity. This also covers fields that your handler does not recognize, so keep those rather than discarding them:

```json
{
  "unmapped": {
    "organization_id": "org_01JuY4bkwkH1x4PodBJaWmh2"
  }
}
```